The site safety check in the built-in browser of Claude Desktop on third-party (3P) deployments compares public site addresses with Anthropic's site safety list. The check is signed out and carries no account, organization or device identifier. The exception is an Admin Console organization, where it is signed in, on the host that serves the configuration. Private addresses, names resolving to them, and internal-suffix or single-label names are never sent. A name under a public domain is checked even if only the organization's VPN resolves it.